Waiting for a submitted message batch to complete is done by polling in the Anthropic C# SDK. After creating the batch through the Claude Message Batches API, the program sleeps for an interval, asks for the batch again by its `ID`, and repeats until processing is over. The refresh call is `client.Messages.Batches.Retrieve(batch.ID)`, and the exit signal is `batch.ProcessingStatus` reading "ended". The 60-second delay below is an example interval.

```csharp
while (batch.ProcessingStatus != "ended")
{
    await Task.Delay(TimeSpan.FromSeconds(60));
    batch = await client.Messages.Batches.Retrieve(batch.ID);
}
```